**Reasoning blocks that arrive blank**

Hannah, a data journalist, prints Claude's responses while testing a script that checks figures for her articles. The reasoning blocks are there in the output, but each one prints as an empty string, so she can't follow how the model reached its conclusion.

On Claude Sonnet 5.5 this is the default behavior. The `thinking` parameter has a `display` field, and on this model it defaults to `"omitted"`, which returns thinking blocks whose text is empty. Setting it to `"summarized"` returns a summary of the reasoning that she can read or print. In the Anthropic Python SDK:

```python
response = client.messages.create(
    model="claude-sonnet-5-5",
    max_tokens=16000,
    thinking={"type": "adaptive", "display": "summarized"},
    messages=[user_message],
)
for block in response.content:
    if block.type == "thinking":
        print(block.thinking)
```

What she sees is a summary of the reasoning. At lower effort, an easy request may yield no thinking block.